**When `ok: true` or `ok: false` is too coarse**

The verdict of a Claude Code prompt hook is a boolean `ok` with a reason, and each event has its own way of handling it. Sometimes a more exact outcome is needed, for example returning `hookSpecificOutput.retry` on `PermissionDenied` or `hookSpecificOutput.decision.behavior: "deny"` on `PermissionRequest`. Those per-event decision control fields are available by writing a command hook for the event, which is the route to finer control on any event.